Samir Ivanov built a small MCP server for his dashboard components and named it after them. After an update it stopped loading in his cloud sessions and on the team's self-hosted runner, though nothing in its code had changed.

The cause is the name. Claude Code 2.1.285 reserved the MCP server name `widgets` in cloud sessions and on self-hosted runners. A user's own server under that name no longer loads there, and neither does one with a close spelling such as `widgets_`.

The fix is to rename the server. Adding a trailing underscore will not work, since close spellings are blocked too, so Samir picks a clearly different name and updates his configuration to match.